Searching an error message for the ID that was requested fails with one 404 from Anthropic's Compliance API, because the body names the file by its underlying UUID. To resolve it, first ask where the ID originated. An ID from `generated_files` calls for a lookup of its chat; otherwise, compare it with recent `claude_file_deleted` or `claude_file_uploaded` activities. Both the generated-file endpoints and the file endpoints behave this way for a `claude_file_...` ID, answering `File not found: <UUID>`.